To show where projected growth, margins and cash come from, an equity research initiation report can use three charts: a revenue bridge of growth drivers, a margin waterfall tracing the path to profitability or margin expansion, and a free cash flow trajectory. The forecast's assumptions are stated beside them, covering revenue growth drivers, margin progression, CapEx as a share of revenue, and working capital. Both lists belong to the Forward Projections part of the report template in the initiating-coverage skill, found in the equity-research plugin of Anthropic's anthropics/financial-services GitHub repository.